**Haiku 5.5 in `/model` on cloud providers**

Haiku 5.5 was added to the `/model` command in Claude Code 2.1.339, released on December 7, 2026. The addition covered three platforms: Bedrock, Vertex and Foundry. From that version, someone running Claude Code on any of the three could find Haiku 5.5 among the models offered by this command:

```
/model
```